**Key names for the `key` action (Claude API, beta computer toolset)**

The `key` action of the Claude API's beta computer toolset, which presses a key or key-combination, treats key names as case-insensitive. It supports common names like "Return", "Tab", "Escape", "Up", "Down", "Left", "Right", "Home", "End", "Page_Up", "Page_Down", "Delete" and "BackSpace". The name is given in the `text` field of the action's input, `BetaComputerKeyInput`:

```json
{ "text": "Page_Up" }
```